**`Anthropic4xxException` (Claude API C# SDK)**

`Anthropic4xxException` is a shared parent class in the C# SDK for the Claude API. All of the SDK's 4xx exceptions inherit from it, including `AnthropicBadRequestException` (400), `AnthropicUnauthorizedException` (401), `AnthropicForbiddenException` (403), `AnthropicNotFoundException` (404), `AnthropicUnprocessableEntityException` (422) and `AnthropicRateLimitException` (429). A `catch` clause for `Anthropic4xxException` therefore matches any of those status-specific classes that an earlier clause has not caught.